**Q: Tempted to reword our Claude app's content so its answers match what the eval rubric accepts, though the current answers read fine to me. Good use of a round?**

A: No. When an output looks correct to you and the grader marks it wrong, `/claude-api hillclimb` categorization calls the case a grader disagreement. The same label applies when the prompt asks for one thing and the rubric (the grader's scoring criteria) asks for another. The repair belongs in the grader, and another content round is the wrong tool. After fixing it, re-grade every variant from stored outputs and compare old grades with new ones before overwriting, since the fix may change which variant leads.